Two engineers have just launched a website for their new inventory product. They have never sold anything and cannot say which businesses to approach, let alone which person inside each one.

Meerko, a plugin on the Claude marketplace that its listing calls "the open-source outbound engine", includes a component named first-customers for this position. It starts from the user's website. From that site, the listing says, it finds 10 companies that could buy from the user, along with who to talk to at each company. The engineers' website is therefore the input, and the result is both the company names and the people to contact. This differs from Meerko's find-leads, which builds a list from an ideal customer. Like the plugin's other components, first-customers uses the Meerko MCP server.